**I've been wrapping my Claude calls in one generic `except` and parsing the error string. Is there something cleaner?**

There is: the Anthropic Python SDK raises a distinct exception class per kind of failure, so you can catch each by type.

- `anthropic.BadRequestError`: the request was bad, with details in `e.message`
- `anthropic.AuthenticationError`: the API key is invalid
- `anthropic.PermissionDeniedError`: the key lacks required permissions
- `anthropic.NotFoundError`: the model or endpoint is invalid
- `anthropic.RateLimitError`: you were rate limited
- `anthropic.APIConnectionError`: a network error occurred

For example:

```python
try:
    response = client.messages.create(...)
except anthropic.BadRequestError as e:
    print(f"Bad request: {e.message}")
except anthropic.AuthenticationError:
    print("Invalid API key")
except anthropic.APIConnectionError:
    print("Network error. Check internet connection.")
```